A software company's manager wants a data scientist brought on as a contractor, working in the office with company tools and embedded in the analytics team. Counsel needs to show where that plan and that label disagree.

The worker-classification skill in Anthropic's claude-for-legal repository (employment-legal plugin) produces a gap analysis, which it calls its most important output. It sets the intended structure, meaning what the requester said they want, beside what the researched tests say the arrangement actually is. Claude then marks each factor:

- 🔴 The described fact conflicts with the intended classification, with the specific test language and citation given. This is a significant misclassification risk if the engagement proceeds as described.
- 🟡 The fact is a weaker point under the test. It is not disqualifying alone but increases risk combined with other factors.
- ✅ The factor supports the intended classification.